**Code review question: a colleague's Managed Agents override sets `model` with only an `id`. Our agent has a geo pin. Anything to flag?**

Flag it. In Claude Managed Agents (beta), `inference_geo` is part of the `model` object and pins the geography that serves model requests. Because a `model` override in `agent_with_overrides` replaces the agent's object in full, leaving `inference_geo` out clears the agent's pin for that session. The session's model requests then follow the workspace's `default_inference_geo`, which may or may not match what the agent specified.

If the session should stay pinned, your colleague needs to add `inference_geo` to the override's `model` object, for example `{"id": "claude-opus-5-6", "inference_geo": "us"}`. The overridden value is validated against the workspace's `allowed_inference_geos` when the session is created. Other sessions on the agent keep its pin.